A short-term API key suits a split setup on Claude Platform on AWS, where one process holds AWS credentials and a different one makes the API calls. The key is a time-limited token generated from those credentials, and it takes the place of a long-lived key from the AWS Console. Typical recipients are an LLM gateway, a serverless function, or a tool that supports bearer tokens but not SigV4 (AWS Signature Version 4) signing. A caller able to generate the token locally already has SigV4 credentials, and SigV4 is then usually simpler.